The resume command that Claude Code prints at exit changed in version 2.1.299 (October 14, 2026) to name the session by its ID and no longer by its name, so nothing in a session name can run when the line is pasted. For a worktree session, the printed command began using `-w` and `-r` if the long flags do not fit the terminal. If neither form fits a kept worktree, rows above it say where to run it.